**Two permissions behind an API key request on Claude Platform on AWS**

An application that sends `POST /v1/messages` with an API key depends on two separate grants. The route itself is authorized by `CreateInference`. The choice to present a bearer token rather than authenticate with AWS SigV4 is authorized by an action that maps to no route at all. Grant it alongside whichever route-mapped actions the key holder should perform. That authentication-layer action is `CallWithBearerToken`.